An operations director without legal training is handling setup for her company. The interview asks what role the business plays with respect to the personal data in its systems, and she would prefer to move on and leave that blank.

Anthropic's privacy-legal plugin, in the claude-for-legal repository, treats skipping this as a failure mode. Its cold-start-interview skill tells Claude not to let the user pass over the question of whether the company is a controller or a processor. If she is unsure, Claude is to walk through it with one test:

> "When your customer's user data comes into your system, whose privacy policy governs it — yours or the customer's?"

The skill notes that a B2B SaaS processor has almost nothing in common with a consumer app controller, and the interview works out which kind of company it is dealing with before anything else.